**Q: We're making our first UK hire and I've only ever dealt with US letters. What does the employment-legal plugin say has to be different?**

According to the hiring-review skill in Anthropic's employment-legal plugin, the UK has no at-will employment, the US arrangement that lets either side terminate without cause or notice. UK employees have statutory protections from day 1. The skill describes unfair dismissal protection as applying after 2 years of service, while automatic unfair dismissal for protected reasons applies from day 1. It also says the offer letter must contain the written statement of particulars under ERA 1996 s.1, covering pay, hours, notice period, holidays, pension, and disciplinary/grievance procedures. The plugin treats its output as a draft for attorney review, not a legal conclusion.